**I keep seeing `/dev/stdin` in the `kubectl` commands for self-hosted Claude Managed Agents. What's going on there, and what prep does the namespace get first?**

The Kubernetes install creates each of the server's Secrets with `kubectl -n cma-server create secret generic <name> --from-env-file=/dev/stdin`. A heredoc (the lines between `<<EOF` and `EOF`) feeds the key and value pairs to the command on standard input.

Before that, the namespace is created and given two pod security labels:

```bash
source secrets.env
kubectl create namespace cma-server
kubectl label namespace cma-server pod-security.kubernetes.io/enforce=restricted pod-security.kubernetes.io/enforce-version=latest
kubectl -n cma-server create secret generic cma-server-db --from-env-file=/dev/stdin <<EOF
PGPASSWORD=$PG_PASSWORD
EOF
```

Here `PG_PASSWORD` is the database password from `secrets.env`. The sandboxes' namespace, `cma`, gets the same two labels.